**Diagnosing parsing failures, missing alerts and blocking issues**

When CrowdSec has a parsing failure, when alerts are missing, or when there is an issue with blocking, the operator has a debugging job to do. Structured diagnostic steps for these three kinds of trouble are part of an operational skill that Claude can use on the CrowdSec Security Engine. It is listed in the Claude marketplace as the CrowdSec plugin.